Recovery code in a genealogy research assistant resends saved messages exactly as first sent. The developer tags the newest message of each turn for caching, so the saved history is full of old tags.

This matters on message threads, a Claude Messages API beta (header `message-threads-2026-08-12` on every request) that keeps a conversation on the server. A `cache_control` breakpoint can't be moved or removed from a thread once it has been sent. The chance to rearrange comes at a replay, when the app sends its own full copy of the conversation under `"thread": {"type": "create"}`, for example after a 404 `thread_not_found`.

Before replaying, strip hand-placed `cache_control` breakpoints from the earlier messages and keep one on the last block. A request with `thread` allows at most 4 breakpoints, and a fifth returns a 400 `thread_unsupported_request`.